**A mentoring conversation: why are there two "first request" guides?**

*Junior engineer:* I searched for how to call Claude from our Google Cloud project and found two setup guides. Is one of them a duplicate?

*Senior engineer:* No, they describe two offerings. With Claude Models on Google Cloud (Anthropic managed), Anthropic operates the Claude API. With Claude Models on Google Cloud (Google managed), Google operates Claude models as part of Google Cloud's Agent Platform. Each offering has a getting-started guide of its own, and each guide takes you as far as a first request.

*Junior:* If they finish in the same place, can I pick either?

*Senior:* Pick the one that matches your offering, because they begin differently. The Anthropic managed guide has you set up your account and then send the request. You will find it at https://platform.claude.com/docs/en/build-with-claude/claude-models-on-google-cloud/anthropic-managed. That offering comes with a new Anthropic organization for your project.

*Junior:* And the other guide?

*Senior:* For Google managed, you install an SDK and then make the call. The steps are at https://platform.claude.com/docs/en/build-with-claude/claude-models-on-google-cloud/google-managed. No Anthropic organization is involved, and the service to enable on your project is the Agent Platform API, `aiplatform.googleapis.com`.

*Junior:* Does that mean only Google managed uses an SDK?

*Senior:* Both offerings use the Anthropic SDK for your language, through different clients. In PHP, Anthropic managed uses `Anthropic\GoogleCloud\Client` and Google managed uses `Anthropic\Vertex\Client`.

*Junior:* Are the first requests themselves alike?

*Senior:* Their formats differ. An Anthropic managed request carries `model` in the body and an `anthropic-version` header. A Google managed request puts `model` in the URL and `anthropic_version` in the body.